Whose identity does a Developer API key take on when it calls the Claude API? It can act as you, which makes it a personal key; select your name with the **(you)** marker. It can act as a service account, a choice open to organization admins alone, which makes it a service account key. Picking **Not linked** yields a legacy workspace key; avoid that for any new integration. All of these are options of one Claude Console setting, **Linked account**, chosen during key creation.